`router.md`, the router prompt of the support-desk example in anthropics/single-agent-loop-kit, held rules that the 2026-10-09 single loop plan flagged as conflicting or aged. "always call orders before shipping" clashes with "route to shipping first" for delivery timing. The second cannot be followed as written because shipping refuses without a tracking id, and merging orders with shipping removes both. "route to returns even if they also ask about something else" invites dropping the other half of a two-part request. The plan says "Think step by step" was written for older models.